`/access` is a Claude Code slash command that shows the verification programs your claude.ai account is in. The Cyber Verification Program is one example of such a program. The command was added in Claude Code 2.1.335, released on December 3, 2026.

```
/access
```